A developer is building a logistics dashboard where an assistant on the Claude Messages API thinks through a routing question, calls a shipment-lookup tool and then writes an answer. She wants dispatchers to see activity throughout. Her assumption is that only the final prose can arrive piece by piece, so she plans a generic "working" banner for everything else.

Streaming on the Messages API covers more than prose. Responses are sent incrementally as server-sent events, and they include three kinds of deltas, meaning incremental pieces of the response:

- text deltas
- tool use deltas
- extended thinking deltas

Her case involves all three kinds of content. With streaming enabled, the dashboard can process the output as it arrives, updating the interface or performing other tasks in parallel. Details on implementing it are at https://platform.claude.com/docs/en/build-with-claude/streaming.